"Claude Models on Google Cloud (Anthropic managed)" is an offering separate from Claude on Google Cloud Vertex AI, and what Vertex AI supports does not tell you which features it has. Its availability has to be looked up on its own. The Vertex AI offering goes by a very similar title in Anthropic's docs, "Claude Models on Google Cloud (Google managed)".